**Why do replies from current Claude models sound different?**

*After moving from an older Claude generation to a current model, the replies are shorter and less triumphant. I assumed something in my integration broke. Did it?*

That change matches how Claude's latest models (the current lineup includes Claude 4.6 and later models and Claude Haiku 4.5) communicate. Compared with previous models, their style is more concise and natural in three ways. They are more direct and grounded, giving fact-based progress reports in place of self-celebratory updates. Their tone is more conversational: slightly more fluent and colloquial, and less machine-like. They are also less verbose, and might leave out detailed summaries for efficiency unless your prompt asks for them.

Some individual models depart from these defaults. Claude Opus 5, for instance, can produce long user-facing responses by default.